**Independent review and pipeline workflow patterns**

"Independent review" is a pattern in Anthropic's Claude Code subagents guide in which a review subagent evaluates code without knowing what tradeoffs were considered, what approaches were rejected, or what assumptions were made. That outside view surfaces issues the main conversation might miss. "Pipeline workflow," from the same guide, chains design, implementation, and testing subagents with explicit handoffs between phases so that each stage receives focused context.